Publishing an update to a custom Agent Skill on the Claude API is not a way to rename it. An update to the Skill's files is made by creating a new version, and that version has to identify itself with the Skill's existing name. Before uploading, check the YAML frontmatter at the top of the bundle's `SKILL.md` file: the value that must agree with the current Skill name is the `name` field.